**I'm seeing `invalid_scope` in my Sign in with Claude logs, sometimes on refreshes and sometimes elsewhere. Same fix for both?**

The fixes differ. In the beta for signing in with Claude, `invalid_scope` from the pushed authorization request (PAR) endpoint or the token endpoint means the requested scope isn't allowed for your app. Turn the scope on from the app's **Permissions** tab, or don't request it.

On a refresh, `invalid_scope` means the refresh asked for a scope that the person didn't approve. Send only approved scopes, or leave out `scope`. Leaving it out gets every approved scope that's still on for your app.